**What JSON does my hook return to pick an option when Claude asks a multiple-choice question? Just the answer?**

The answer alone isn't enough. For Claude Code's `AskUserQuestion` tool, your `PreToolUse` hook returns `"allow"` with an `updatedInput` that repeats the original `questions` and adds an `answers` object. Each key in `answers` is a question's text, and each value is the chosen answer. This output picks `React`:

```json
{
  "hookSpecificOutput": {
    "hookEventName": "PreToolUse",
    "permissionDecision": "allow",
    "updatedInput": {
      "questions": [
        {
          "question": "Which framework?",
          "header": "Framework",
          "options": [{"label": "React", "description": "Component library"}, {"label": "Vue", "description": "Progressive framework"}],
          "multiSelect": false
        }
      ],
      "answers": {"Which framework?": "React"}
    }
  }
}
```